**Q: My Postgres password is full of odd symbols. Do I have to squeeze it into the Claude apps gateway's connection URL?**

No. The `store` block of `gateway.yaml` has an optional `password` field that accepts any characters and takes precedence over credentials in the URL. It's the recommended place for the database credential, because it keeps the credential out of `postgres_url`. An optional `username` field similarly overrides the user named in the URL.

```yaml
store:
  postgres_url: ${POSTGRES_URL}
  username: ${DB_USER}
  password: ${file:/var/run/secrets/db-password}
```

If the password lives in a mounted file, `store.password` is the field to use: a `${file:/path}` reference must be a field's entire value and isn't expanded inside a longer string such as the URL.